**Lab exercise: one Claude request, two ways to supply credentials (C#)**

This exercise builds a console program with the official Anthropic C# SDK and runs it first with credentials from the environment, then with an injected key.

*Step 1.* In the project folder, run `dotnet add package Anthropic`. The client class, `AnthropicClient`, becomes available through `using Anthropic;`.

*Step 2.* Create the client with no arguments and send a message to Claude Opus 5.6.

```csharp
using Anthropic;
using Anthropic.Models.Messages;

AnthropicClient client = new();

var parameters = new MessageCreateParams
{
    Model = "claude-opus-5-6",
    MaxTokens = 16000,
    Messages = [new UserMessageParam { Content = "What is the capital of France?" }]
};
var response = await client.Messages.Create(parameters);
Console.WriteLine(response);
```

`MessageCreateParams` and `UserMessageParam` come from `Anthropic.Models.Messages`. The bare `new()` finds credentials in the environment, in the form of `ANTHROPIC_API_KEY`, `ANTHROPIC_AUTH_TOKEN` or a profile from `ant auth login`. This is the preferred form for local development, and no key is written into the program.

*Step 3.* Suppose the program must use one particular key, stored in a variable named `MY_API_KEY`. Replace the client line with this:

```csharp
AnthropicClient client = new() {
    ApiKey = Environment.GetEnvironmentVariable("MY_API_KEY") ?? throw new Exception("MY_API_KEY is not set")
};
```

*Questions and answers.*

1. When is the step 3 form appropriate? Only when a specific key has to be injected. Even then the key is read at run time and is never hardcoded.
2. Does the step 3 client fall back to an `ant auth login` profile? It does not. Once `ApiKey` is set, the client stops reading the profile.
3. What does the `throw` guard against? A missing variable would assign null to `ApiKey`, and assigning null also stops the profile from being read.